The sign-in page keeps rejecting Olivia's return address, though she is sure she registered it. On her identity provider she entered `http://localhost:6276/oauth/callback`, reasoning that this name and the numeric loopback address both mean her own computer. She is testing a remote Model Context Protocol (MCP) server from a terminal with default settings.

In the MCP Inspector's OAuth flow, redirect URIs must match the registration exactly. To an authorization server, `http://localhost:6276/...` and `http://127.0.0.1:6276/...` are different URIs, even though they reach the same listener. The Inspector's command-line client (CLI) and terminal interface (TUI) use `http://127.0.0.1:6276/oauth/callback` by default, which differs from what Olivia registered. She can register that default, or keep her registration and pass the matching URL as a flag:

```
--callback-url http://localhost:6276/oauth/callback
```